**Q: While debugging a GitHub Actions workflow in anthropics/claude-code, what are the rules on permissions and on what gets logged?**

The repository's `CLAUDE.md`, which guides Claude Code and other coding agents working in anthropics/claude-code, gives two rules. First, keep each workflow's `permissions:` block minimal. Second, never print tokens or environment variables in workflow logs. The second rule is worded as "never", and `CLAUDE.md` gives no exception for debugging, so a step that dumps environment variables to the log goes against it. Both rules sit in the same guidance as the three protections for jobs that call Claude: the egress-firewall runner, the network allow list and auto permission mode.